# Glossary: terms for running an eval of a Claude app

These entries follow the build-eval workflow of the claude-api skill.

**Runner.** The script, CLI or test suite that sends each input example to the app. Among the available ways of invoking the app, it uses whichever is nearest to production and still safe to repeat N times in a row.

**Entry point.** The place where production input enters the application. Calling it directly from the runner is one of the accepted invocation options, provided that repeated calls are safe.

**Test-mode wrapper.** A thin layer around the entry point, used as the stubbing fallback. It mocks dependencies that touch production (database writes, outbound emails, external side effects) and nothing else, so the remaining code runs for real.

**Pilot row.** The result row written when the runner is first run. It is complete only when `model`, `usage`, the trace file and each guardrail field that the user picked are present and non-trivial. Gaps matter because they repeat: anything missing or zero here is missing or zero on all N cases, and it usually cannot be rebuilt once the full run is over. The runner is fixed until one row is complete.

**Variant directory.** A directory such as `baseline` or `v2` that holds one variant's results. A file generated by the model is written here.

**Flow root.** The directory `.claude/hillclimb/<flow>/`. Every attachment `ref` is relative to it, under both the full viewer and the lite report.

**Output artifact.** Something the app produced during a case, attached to the assistant turn that produced it:

```json
{"role":"assistant","content":"...","attachments":[{"kind":"html","ref":"baseline/out/case_3.html"}]}
```